The owner of a small bike repair shop tracks parts orders in Notes on the shop's Mac. His business partner finds an add-on that would let Claude read and edit those notes, sees Apple's name in the title, and asks whether Apple stands behind it.

It does not. Read and Write Apple Notes, an extension in the Claude marketplace on claude.com, states in its listing: "It is not affiliated with or endorsed by Apple Inc." The word Apple in the name points to the app the extension works with, the macOS Notes app, where it lets Claude create, read, update and list notes. The listing also says the extension uses macOS automation features. Working with Apple's app and operating system does not make it an Apple-affiliated or Apple-endorsed product.